**Does `ANTHROPIC_CONFIG_DIR` still put my on-disk profile first?**

*We set it so the Python SDK prefers our saved profile over the federation variables on the box.*

That ordering belonged to v1. The Python `anthropic` SDK v1 chose the active on-disk profile ahead of the workload identity federation variables whenever `ANTHROPIC_CONFIG_DIR` was set or an `active_config` file existed. In v2, with no credential passed in code, the federation variables come first and the active profile is last.

To keep using your profile, set `ANTHROPIC_PROFILE` to its name. A profile named that way ranks above the federation variables, though it still ranks below `ANTHROPIC_API_KEY` and `ANTHROPIC_AUTH_TOKEN` if either is set.